**Troubleshooting: the reviewer can't judge the pilot grades in `/claude-api build-eval`**

*Symptom.* The owner of a Claude-powered app is asked to approve an eval's grading method but says there is nothing concrete to check, or that the charts the app generated are nowhere to be seen.

*Cause 1: the review happened in chat.* In the `/claude-api build-eval` workflow, the pilot (a few trial cases that have been graded) is reviewed through `report.html`. Save the cases under `.claude/hillclimb/<flow>/baseline/` as `results.jsonl` rows plus `traces/<id>_rep0.json` files. Run the report builder on the flow directory and hand over the file it creates.

*Cause 2: the owner doesn't know where the exchanges are.* The report has two forms. With the full viewer, send them to the Transcripts tab, where clicking into a case reveals the system prompt, all tool calls with their results, and the model's response, beside the grade and the judge's reasoning. With the lite report, the route is the link from each case's row to its trace file.

*Cause 3: artifacts aren't visible.* Artifacts include input PDFs or images, generated HTML, SVG or plots, and files the model wrote. For the full viewer, fill the `attachments` slots so that they render in the Transcripts tab. For the lite report, list the artifact paths in the handover message. Either fix belongs before the request for sign-off, since nobody can approve grading whose raw material they haven't read.

*Cause 4: latency appears only as a percentage.* A line like "33% faster than baseline" hides whether the wait is 2 s or 20 s. Lead with absolute values such as "19.8 s/turn, $0.031/call, 480 output tokens", which reflect what production will feel like, and follow with the relative change.